Early access on Claude Platform covers two kinds of thing: experimental features and new model capabilities. A developer can use them ahead of the point when they become part of the standard API. Dynamic workflows in Claude Managed Agents, where an agent writes programs that run many agents, are one such feature and are in beta on every model. The mechanism for this access is the beta header, in this case `managed-agents-2026-04-01`.